A systems administrator inherits a set of scripts from a colleague who has moved to another team. The scripts call an organization-level address on the Claude platform, and he wonders whether they point at something outdated and whether they will break tomorrow.

His scripts use the Admin API endpoints at `/v1/organizations/tunnels`. Those endpoints have been superseded by the Tunnels API at `/v1/tunnels`, but they remain available during a migration window, so the scripts can keep calling them while he moves over.

```
Superseded (Admin API):  /v1/organizations/tunnels
Tunnels API:             /v1/tunnels
```

Moving to the newer paths carries conditions of its own. The Tunnels API is in research preview, requires the `anthropic-beta: mcp-tunnels-2026-06-22` header, and may change without a deprecation period. When he rewrites the scripts for `/v1/tunnels`, each request needs that header.